**Git 403s from self-hosted Claude Managed Agents, but the token's fine and worked a minute ago. Ideas?**

Check how much Git traffic the session has moved. A self-hosted Claude Managed Agents server adds up the uploads and downloads that it carries for one session, and when the total reaches `git.max_session_transfer_bytes` (`CMA_GIT__MAX_SESSION_TRANSFER_BYTES`), it answers that session's next Git requests with a `403`. The default is `8589934592` bytes, or 8 GiB.

The count goes back to zero each time a sandbox picks up the session. To allow more traffic, raise the value, or set `0` for no limit. Any nonzero value has to be at least `1048576`.